The Next steps checklist closes the sweep report of the policy-monitor skill in the privacy-legal plugin (anthropics/claude-for-legal). It has three items. Each REQUIRED update, a gap where the privacy policy misrepresents practice, needs a decision before the associated feature or processing goes live, or immediately if it is already live. ADVISABLE updates are lower urgency but worth addressing at the next policy refresh. The last item gives the date of the next scheduled sweep.